# Exercise: one MCP server or two in Claude Code?

Claude Code connects only once to an MCP (Model Context Protocol) server that is defined in several places. Servers at local, project and user scope are compared by name. Plugin-provided servers and claude.ai connectors are compared by endpoint, meaning the URL or command they point at, against enabled servers of higher precedence.

Suppose a project's `.mcp.json` defines an enabled server at `https://example.com/mcp`. A plugin bundles a server under a different name. Is it a duplicate?

| Plugin's URL | Difference | Result |
| - | - | - |
| `HTTPS://EXAMPLE.com/mcp` | Letter case of scheme and host | Same endpoint |
| `https://example.com:443/mcp` | Default port for `https` | Same endpoint |
| `https://example.com/mcp/` | Trailing slash | Same endpoint |
| `https://example.com/v2/mcp` | Path | Two servers |
| `https://example.com/mcp?team=a` | Query string | Two servers |
| `https://alice@example.com/mcp` | Userinfo | Two servers |
| `https://example.com:8443/mcp` | Non-default port | Two servers |

In the first three rows, the project definition is the one Claude Code connects. Precedence runs from local scope to project scope, user scope, plugin-provided servers and finally claude.ai connectors, and project scope sits above plugins. The plugin's different name doesn't change that, since plugins are matched by endpoint.

Now remove the project entry and suppose only a plugin server and a claude.ai connector share the URL. The plugin's definition normally wins. In `claude -p`, Agent SDK and VS Code sessions the connector wins, because connectors rank above plugin-provided servers there.